**Before I link our Google Cloud project for Claude user profiles, is there anything I can't take back? We also offer our end customers ZDR.**

The link itself is what you can't undo on your own. Once a cloud account or project is linked to the Anthropic organization that holds your user profiles (they attribute requests to end customers), you can't unlink it yourself. Decide carefully which organization that should be before anything is linked to it. This applies to a project on Claude Models on Google Cloud (Google managed) and equally to an AWS account on Amazon Bedrock.

Since you offer zero data retention (ZDR) to end customers, one more step comes first: plan how to separate traffic together with your Anthropic account team, and link only after that.